**A placeholder reply that closes the call by accident**

An application starts a slow export through a custom tool, replies at once with "Export in progress", and plans to deliver the outcome minutes later. If that first reply omitted `status`, the call no longer accepts the outcome. The Claude API treats a first `tool_result` with no `status` as the call's final result, whatever the message claims about ongoing work. To keep the call open under async tools, the first block must include `status: "running"`.